**PreToolUse `"allow"` in plan mode**

A `PreToolUse` hook's `"allow"` has no effect in Claude Code's plan mode on a file edit or any other call that isn't read-only. Such a call gets the same prompt, block, or approval it would get with no hook at all. Claude Code does still apply any `updatedInput` the hook returns. `ExitPlanMode` is the exception: if the hook answers that tool with `"allow"` and `updatedInput`, it still runs without a prompt.